**Preserved-thinking 400: three enforcement levels**

The preserved-thinking 400 is the Claude API's default error when an enforced check finds that a replayed `thinking` block no longer matches the `system`, `tools` and messages that produced it. How reliably it appears depends on the model:

| Model | Enforcement |
|---|---|
| Claude Fable 5.2, Claude Mythos 5.2, the 5.6 models | Every account, no record-only mode |
| Claude Mythos 5.1 | By default |
| Claude Fable 5.1, Claude Opus 5.5, Claude Sonnet 5.5, Claude Haiku 5.5 | With `prefix_mismatch_behavior` unset, a failing request may or may not get it |